On his laptop, a freelance front-end developer is prototyping an embedded meeting page, and his local dev server doesn't yet send the isolation headers that production will have. He uses the Client View of the Zoom Meeting SDK Web. The Zoom plugin's SharedArrayBuffer guide points to the `disableCORP` option of `ZoomMtg.init`, meant for development without COOP/COEP headers (`Cross-Origin-Opener-Policy` and `Cross-Origin-Embedder-Policy`):

```javascript
// Client View - use disableCORP for development without headers
ZoomMtg.init({
  disableCORP: !window.crossOriginIsolated,
  // ... other options
});
```

The value is the negation of `window.crossOriginIsolated`, the property that reports whether the page is cross-origin isolated. On his headerless dev server `disableCORP` evaluates to true, and on an isolated page it evaluates to false.